A marketing operations analyst has campaign data in one place, account ownership in another, and account chatter in a chat tool, and needs to decide what to hook up first for a per-rep update. For his sales digest built with Claude Code, Anthropic's Adam Ward connected Claude to BigQuery via MCP. BigQuery is the Anthropic marketing team's source of truth, offering granular insight into data from HubSpot, Clay, and Salesforce. Ward wanted to start simple, so he began with the team's single source of truth for events and webinars. Personalization came from two more inputs: he had Claude pull each rep's territory from the CRM and any relevant account updates communicated in Slack. With those, Claude could parse the event data and the account information together to produce a personalized weekly update. Ward described the setup on August 24, 2026.